An upgrade path across Sonnet versions can break a request that switches thinking off. Consider Claude API code sending `thinking: {"type": "disabled"}`. On Claude Sonnet 5 (`claude-sonnet-5`) the setting is accepted and overrides the default adaptive thinking. Change the model to Claude Sonnet 5.5 (`claude-sonnet-5-5`), which also thinks adaptively by default, and the same setting produces a 400 error; that model uses `{"type": "between_tools"}` at `high` effort or below to drop up-front thinking. Move on to Claude Sonnet 5.6 (`claude-sonnet-5-6`) and no off switch exists, since its adaptive thinking is always on.